`approvals_enabled` and `previous_approvals_enabled`, on the Compliance API's `claude_code_review_repository_updated` activity, report whether Claude Approvals was on after and before a Claude Code Review repository change. Either can be missing. `approvals_enabled` is absent when no value is saved, which isn't an off: a repository then follows its GitHub organization's value. It is also absent when Claude Approvals was off both before and after the change. `previous_approvals_enabled` is absent when no value had been saved, or when the setting was off before and after.